**How does Claude Code's auto mode know whether `git reset --hard` would wipe out my work?**

Before a command that would discard uncommitted work, such as `git reset --hard` or `rm -rf`, Claude Code can run `git status` itself. It shows the classifier, the model reviewing actions for you, whether staged, modified, or untracked work is present. Untracked files are reported in that check even when the repository's git configuration sets `status.showUntrackedFiles=no`.

One case may surprise you. Under server-side classifier review, `git reset --hard` can be blocked even on a clean working tree. After that block, the classifier can see the clean status and allow Claude's retry.